**When a hash lookup or a TRES session fails**

If authentication with TRES Finance fails during a transaction analysis, the user should be told to check their TRES connection and re-authenticate. If the lookup turns up no such transaction, the user should hear that TRES has no match for the hash and be offered two choices: check that hash or supply another. Both responses are listed in the error-handling table that directs Claude in tres-tx-story, the transaction-hash skill in the TRES Finance plugin for Claude Code.